**Questions and answers on commands and configuration in anthropics/financial-services**

*What is a command in Claude for Financial Services?*
It is a slash action that the user triggers explicitly. Examples in Anthropic's anthropics/financial-services repository are `/ic-memo`, `/earnings` and `/comps`. Each vertical plugin keeps its commands in `plugins/vertical-plugins/<vertical>/commands/`.

*Where are the files for headless deployment?*
They are in `managed-agent-cookbooks/<slug>/`. The repository calls them managed-agent wrappers, and each is made of `agent.yaml`, depth-1 subagents and steering examples. Subagent delegation (`callable_agents`) is marked as a Research Preview capability.

*Which command teaches Claude a firm's slide layouts?*
The `/ppt-template` command teaches Claude branded PowerPoint layouts.

*What else is a firm expected to change?*
The agents and plugins are reference templates meant for tuning. A firm can aim `.mcp.json` at its data providers and internal systems, place its terminology, processes and formatting standards in skill files, and edit `agents/<slug>.md` to change an agent's scope. For a workflow that the repository leaves uncovered, the firm can copy the structure and add its own.

*What does `/claude-for-msft-365-install:setup` do?*
It runs the claude-for-msft-365-install plugin, which guides an IT admin through setting up the Claude Microsoft 365 add-in. The admin generates the customized add-in manifest, grants Azure admin consent and writes per-user routing config via Microsoft Graph.

*Can that plugin be installed in Claude Cowork?*
It is a Claude Code plugin, not a Cowork plugin. It is installed and then run like this:

```bash
claude plugin install claude-for-msft-365-install@claude-for-financial-services
/claude-for-msft-365-install:setup
```